An operator who has just re-run the `setup` service to rotate a tunnel token might look for an API credential to clean up afterward. In the programmatic-access Docker Compose flow for MCP tunnels on Claude Platform (research preview), that search turns up nothing: no API token exists to be revoked. The reason lies in the setup component's authentication method, which is Workload Identity Federation.